Showing a story word by word and then saving the finished reply with its output token count does not force a choice between streaming and a full response. In the Claude TypeScript SDK, the same stream supports both. Loop over it first, then ask it for the assembled message, whose `usage.output_tokens` field holds the count. The method that returns it is `finalMessage()`.

```typescript
const stream = client.messages.stream({
  model: "claude-opus-5-6",
  max_tokens: 64000,
  messages: [{ role: "user", content: "Write a story" }],
});

for await (const event of stream) {
  if (event.type === "content_block_delta" && event.delta.type === "text_delta") {
    process.stdout.write(event.delta.text);
  }
}

const whole = await stream.finalMessage();
console.log(whole.usage.output_tokens);
```